# Briefing: How Far Lead Follow-Up for GoHighLevel Reaches Beyond Leads

**Subject.** Lead Follow-Up for GoHighLevel is MakeBox's plugin in the Claude marketplace for answering GoHighLevel leads. This briefing covers what it offers outside that task.

**Range of tools.** According to the plugin's listing, users get all MakeBox tools for GoHighLevel and not only those for lead follow-up. The listing puts the number at more than 700 actions. It names these areas, and adds that there are more:

- contacts
- conversations
- calendars
- deals
- workflows
- invoices
- emails
- social posts

**The skill for other work.** Among the plugin's skills, which are its named task handlers, `more-gohighlevel-tools` is the one for everything else. It reads or changes any part of GoHighLevel other than lead follow-up, and it can show everything MakeBox can do there. Its description directs that it be used when no other installed skill fits. A request about an invoice or a calendar, for example, falls outside lead follow-up and so within this skill's stated scope.

**Connection.** The plugin includes a connector called Makebox Ghl. The address it connects to is `mcp.makebox.ai`.

**Plan coverage.** The listing states that one MakeBox plan covers all the tools and all MakeBox plugins for GoHighLevel. On that statement, the follow-up tools and the wider set of more than 700 actions come under the same plan, as do MakeBox's other GoHighLevel plugins.